The longer-TTL lever, meaning a switch to a longer time to live for Claude API prompt cache entries, can be sized from request timestamps. Run the TTL walk, which sorts timestamps and counts a hit when the gap to the prior request is no greater than the TTL, once for every TTL the platform offers. The difference between the resulting hit rates is the lever's ceiling on that application's real traffic, an upper bound rather than a promised saving.